Mei's integration test fails on its last line. She stores a fixed token for an MCP server, then checks that the response holds the same token she sent, and the field is missing. Nothing is broken. She is calling Create a Credential in the Claude API's Managed Agents beta (`POST /v1/vaults/{vault_id}/credentials`), which saves a credential in a vault, and sensitive credential fields are never returned in responses.

Her request's `auth` object had `token`, `mcp_server_url` and `"type": "static_bearer"`. The response's `auth` object for a `static_bearer` credential contains only two of them:

```json
"auth": {
  "mcp_server_url": "https://example-server.modelcontextprotocol.io/sse",
  "type": "static_bearer"
}
```

The `token` is not echoed back. Mei should drop the token comparison and have the test check for HTTP 200, the expected `mcp_server_url` and the `static_bearer` type.